# Briefing: adopting the Commit Commands Plugin

**What it is.** The Commit Commands Plugin automates common git operations so that a single slash command replaces several git commands. Anthropic is its author, and version 1.0.1 is the number given in its README. The files are in the `plugins/commit-commands` folder of the GitHub repository anthropics/claude-plugins-official.

**What it provides.** There are three commands. `/commit` creates a commit with a generated message. `/commit-push-pr` commits, pushes and creates a pull request. `/clean_gone` removes local branches that have already been deleted from the remote repository.

**What to set up.** All three commands need git installed and configured. `/commit-push-pr` has a further requirement, since it opens the pull request by calling `gh pr create` from the GitHub CLI, known as `gh`. When that call fails and no pull request is created, the README's remedies are these:

1. Install the GitHub CLI. On macOS the command is `brew install gh`, and installation details are at cli.github.com.
2. Authenticate by running `gh auth login`.
3. Ensure that the repository has a GitHub remote.

**What to schedule.** One tip in the README comes with a frequency: run `/clean_gone` weekly so that the branch list stays clean. The README describes the command as safe to run, because it only removes branches already deleted remotely, and calls it especially useful after several pull requests have been merged.